**Q: What prompt do I give Claude to work out my AI use cases?**

In AI Fluency for Scientists (beta) on Claude Academy, the lesson "Come up with starting use cases for AI" has you write notes first, then start a new chat at claude.ai and ask Claude to sharpen them. Replace each bracketed blank:

```
I'm a [your role] and my work focuses on [your research area]. I'm deciding what I want to use AI for. Here are my notes.

What takes too long: [what takes too long]
What I would do instead: [what you would do instead]
What I want to keep doing myself: [what you want to keep]

Advise me on how AI can best help me in my work. Think ambitiously, and push my thinking forward.
```